**What a permission callback receives in the TypeScript Agent SDK**

A permission callback needs to know which tool is being called, with what input, and whether to stop. It gets the tool as a string and the input as `Record<string, unknown>`. The third argument carries abort notification in `signal`, the call's unique ID within the assistant message in `toolUseID`, and a `requestId` string (Claude Code v2.1.199 or later). The promise resolves to a `PermissionResult`, or to `null` only if the app already sent the response itself. This shape is the TypeScript Agent SDK's `CanUseTool` type.

```typescript
const canUseTool: CanUseTool = async (toolName, input, { signal, toolUseID, requestId }) => ({
  behavior: "allow",
  updatedInput: input
});
```